`lifecycle { destroy = false }`, placed in a `removed` block, makes Terraform stop managing an Anthropic resource without archiving it. Use it when refactoring an Anthropic Terraform provider configuration and a workspace or other resource should leave Terraform but stay as it is. A different lifecycle setting covers resources that remain under management and that a mistaken plan must never archive. Add this to them:

```hcl
lifecycle { prevent_destroy = true }
```